**`concurrent_membership_change` (Claude API)**

`concurrent_membership_change` is a Claude API Organization error returned with HTTP status 409. It signals that another change to the organization's members is already in progress. The documented response is to retry the request once that other change completes. Its `details` field is a `ConcurrentMembershipChangeErrorDetails` object carrying the code:

```
error_code: "concurrent_membership_change"
```